**Briefing: Buying the AirOps AI Marketing Platform Through the Claude Marketplace**

**Purpose.** This briefing sets out what the AirOps AI Marketing Platform is, how Claude figures in it, and how an organization can purchase it.

**The product.** In the Claude Marketplace, the AirOps AI Marketing Platform carries the label "AI Search Platform" together with the designation "Powered by Claude." It is offered by AirOps, one of the companies whose products are listed in the marketplace.

**What AirOps claims it does.** According to AirOps, marketers use the platform and its agents for three purposes. One is analyzing how a brand is performing. Another is carrying out strategy across key channels. The third is staying ahead of competition. AirOps describes the platform and agents as powered by Claude and backed by support from AirOps' team of experts.

**Purchase route.** The platform is available through the Claude Marketplace. An organization that already has an Anthropic commitment can apply that commitment to the AirOps AI Marketing Platform. The condition matters: the option to apply a commitment is described for organizations with an existing Anthropic commitment.

**Next step.** The listing invites organizations to get in touch, in its words, to "find the right path for your organization."